**The TRES error "does not exist for organization"**

"does not exist for organization" is an error message covered by the tres-settings-management skill in the TRES Finance plugin for Claude Code. According to the skill, it means the internal account ID was not found in that organization. The listed fix is to verify the wallet address and re-resolve it, that is, look up the ID from the address again. The skill resolves addresses with this query:

```graphql
internalAccount(identifier: "0x...")
```